**Q: One of my hookify rules is getting in the way this week, but I'll want it back later. I can switch it off and keep the file, right?**

Yes. Each rule in the hookify plugin has a required boolean field called `enabled` in its YAML frontmatter. With `true` the rule is active, and with `false` it is disabled and won't trigger. Changing that one value toggles the rule without deleting it:

```yaml
enabled: false
```

The name, event, pattern and message all stay in the `.claude/hookify.{rule-name}.local.md` file. When you want the rule working again, set the line back to `enabled: true`.